The propose-detectors step of the fraud-detection skill in Anthropic's anthropics/healthcare repository has a fallback for certain rejected candidates. If a candidate fails gate 1, determinism (expressible as a SQL predicate), or gate 2, citation (names a public rule or table), it cannot be a deterministic detector. Provided that it is a real recurring pattern, it becomes an adjudicate-time check instead, a markdown file that the adjudicate and synthesize prompts read.